The "escalate by" column is blank for one line in a bakery franchise's security report. The control reads `failed` with a `null` `current_value`, and the developer cannot tell which date to count from.

That line is row 11 in the decision table of the daily Security posture check for the Claude Compliance API, provided the newest stored Activity Feed activity is absent or its value is not `control_failed`. It means your store lacks an attestation as Failed (`control_failed`).

Record the first run on which the Security posture endpoint shows that `status`, and count 15 days from it. Read the feed again, and store and flag a placeholder (a stand-in record) only if nothing arrives in that time; a first run stores it at once, with no review. Row 10 (attestation present, activity missing) differs: its 15 days count from `attested_at`. For row 11, also act once when `status` leaves `failed`.